# Email updates from Anthropic: an Enterprise plan setting

An organization on a Claude Enterprise plan can decide whether Anthropic emails its members about getting more from Claude. The control is a setting named **Email updates from Anthropic**. While it is on, Anthropic sends members messages that cover new features, tips, and occasional offers. The setting is on by default.

**Who controls the setting.** Owners and Primary Owners of Enterprise plans can change it. A member who holds a custom role that includes Owner access can change it as well. Not every Enterprise organization has the setting, and an Owner who doesn't see it should contact Support.

**Whose email it affects.** The people who can change the setting and the people it affects are overlapping groups, but they are not the same. Updates sent to Owners and Primary Owners are unaffected, whichever way the setting is turned. Members with a custom role are affected, even when that role includes Owner access. A person in such a role can therefore turn the setting off and, in doing so, stop their own Anthropic email updates. Emails sent to Owners, Primary Owners, and admins about running the organization fall outside the setting too.

**What arrives regardless.** Turning the setting off does not silence transactional notices. These are account, security, billing, and legal emails, along with sign-in links, and members continue to receive them.

| Recipient | Can change the setting | Updates affected by it |
|---|---|---|
| Primary Owner | Yes | No |
| Owner | Yes | No |
| Custom role that includes Owner access | Yes | Yes |